To learn whether Anthropic accepted the connect token of a Claude Enterprise MCP tunnel, look in the log of the tunnel client. A healthy install prints lines that name your routes, and it prints nothing saying `at capacity`. The text that marks those acceptance lines, and the string to search for, is `relay authenticated`.